During a checkout outage, a customer support lead follows the Slack thread and needs pictures she can actually see. A block of diagram code would be useless to her, and four images arriving one at a time would be harder to follow.

The charts reference in Anthropic's claude-tag-oncall plugin (`references/charts.md` in anthropics/claude-tag-plugins) tells Claude to render every chart itself. The steps are to fetch the data with whatever tools the session holds, draw with a plotting library such as matplotlib, save a PNG, and upload the file.

Two rules cover delivery. When there are several images, they go in a single file-upload call, never one call per image. Chart source is never pasted into the thread, because Slack renders none of it. If Claude has four figures for the outage, the support lead should get four finished PNG files from one upload call.